Repairing a question's wording can break a wrong-answer choice that previously worked, so every changed item goes back through both verification gates. If it fails once more, Claude swaps in a new item instead of patching it another time. Both files, the handout for students and the guide for the teacher, are overwritten in `$OUTPUT_DIR`, so the teacher's first view is of the corrected version. These are the closing verification steps of k12-check-for-understanding, a skill in Anthropic's GitHub repository anthropics/k12-teacher-skills.